# Scenario: a Claude Console admin's home address changes overnight

Priya is an admin of a Claude Platform organization that uses the IP allowlist, a beta feature that admits only listed IP ranges. She added her home address to the list last month. This morning the Claude Console shows **Your current network can't access this organization**, because her home connection now has a different address. Home and mobile addresses can often change this way without notice.

Her quickest option needs no edit to the list. She can connect to the company VPN, which is listed, and click **Try again**, or reload the page if no such button appears. She could also message Tomas, another admin working from the listed office network, and ask him to add her new address.

Today the VPN is down and Tomas is away. Priya can still help herself, for one reason: **Allow admins to access this settings page from any IP address** was selected when the allowlist was set up. Had it been left clear, the settings page would be closed to her from this network. She clicks **Open IP allowlist** (going to the Security page also works), clicks **Add it** to add her current address, then clicks **Save** and confirms. Turning the allowlist off from that page would also have restored access. She waits, since access can take up to 15 minutes to return.

Her organization has the Compliance API set up, so its Activity Feed records the change to the allowlist, and the team can audit it later.